**Claude for finance teams: what it produces**

Claude, once given access to a finance team's tools and work, can help create four kinds of output. It writes reports and commentary from the team's own numbers, such as variance commentary, a board update, or a budget summary, delivered as a doc, slides, or a dashboard. Its drafts can be finished together: a reviewer edits directly or leaves a comment asking Claude for the change. It follows templates and rules stored in a project. Recurring work, like a flash report after close or a weekly cash summary, can be saved as a skill or run on a schedule.